**I always assumed I had to sit with Claude and guide it message by message. Is there a way to give it a bigger job and walk away?**

There is, and it's called Cowork. With Cowork you hand Claude a goal on your desktop, leave it to work, and check back later to find the work completed. The results range from polished documents to organized files and synthesized research. You might, for example, give it the goal of organizing a messy set of files, or of pulling research together into a single synthesis, and return afterwards to review the outcome. Choose Cowork when what you want is to set a goal and come back to the result.